**I assumed an Admin API key could do everything, but Terraform won't manage my agents with it. What should I authenticate with?**

An Admin API key isn't accepted for the Claude Managed Agents resources in the Anthropic Terraform provider, such as `anthropic_beta_agent` (beta) and `anthropic_skill`. On the Claude API, three common options work:

- A federation profile whose rule has the `workspace:developer` scope. Any other scope fails.
- A login that holds the default scopes.
- A Developer API key scoped to a workspace.

Reaching for an admin login won't help either. Signing in with `--scope org:admin` swaps out the default scopes instead of adding to them, so that login loses what these resources need.